# Troubleshooting: Get Compliance Settings results on the Claude API and Claude Platform on AWS

These entries cover `GET /v1/organizations/compliance_settings`, which tells you whether the Compliance API is enabled for your organization.

**The state is `enabled`, yet nobody enabled the Compliance API on this organization.**
Check whether the organization has a parent organization. If it does, it reads the state inherited from the parent's configuration, so the parent can be the origin of the value.

**A child organization reads `enabled` although its parent's configuration would not explain it.**
Inheritance has an exception. An organization with a parent reads `enabled` when the Compliance API is on for that organization by itself.

**Code that compares `state` with `"enabled"` never matches.**
The `state` field holds an object. Its two variants are `ComplianceSettingsStateEnabled` (`{"type": "enabled"}`) and `ComplianceSettingsStateDisabled` (`{"type": "disabled"}`). Compare the `type` nested inside `state` instead.

**You are on Claude Platform on AWS and are unsure that your request is built correctly.**
Compare it with this command, which targets a regional host and uses AWS SigV4 request signing:

```bash
curl https://aws-external-anthropic.$AWS_REGION.api.aws/v1/organizations/compliance_settings \
    -H 'anthropic-version: 2026-10-21' \
    --aws-sigv4 "aws:amz:$AWS_REGION:aws-external-anthropic" \
    --user "$AWS_ACCESS_KEY_ID:$AWS_SECRET_ACCESS_KEY" \
    -H "x-amz-security-token: $AWS_SESSION_TOKEN" \
    -H "anthropic-workspace-id: $ANTHROPIC_AWS_WORKSPACE_ID"
```

Confirm that all five variables are set: `AWS_REGION`, `AWS_ACCESS_KEY_ID`, `AWS_SECRET_ACCESS_KEY`, `AWS_SESSION_TOKEN` and `ANTHROPIC_AWS_WORKSPACE_ID`. The session token travels in `x-amz-security-token`, and the workspace ID travels in `anthropic-workspace-id`.